**Converting the `The answer is (` prefill**

`The answer is (` is a prefill, a final `assistant` message, paired with a one-token limit so that Claude Opus 4.5 returns just a letter:

```python
model="claude-opus-4-5-20251101",
max_tokens=1,
messages=[
    {
        "role": "user",
        "content": "What is Latin for ant? (A) Apoidea, (B) Rhopalocera, (C) Formicidae",
    },
    {"role": "assistant", "content": "The answer is ("},
],
```

For a Claude model that doesn't accept prefills:

1. Change `model` and delete the `assistant` message.
2. In the system prompt (`system`), ask for only the letter.
3. Raise `max_tokens` to cover the whole response.
4. Take the letter from the `text` block, and don't join it to the old prefill.